Each machine that runs Claude Code should be signed in with its own `/login` rather than with a login carried over from another computer. If you moved your saved login, for example the `.credentials.json` file, to a second machine and are now being logged out repeatedly, sign in on both and stop copying it. The recurring message in this situation is `Login expired`.